**Q: I'm new to this. I started a Claude Code session in the cloud, and now I'd like to carry on with it on my own computer. How would I find out how to do that?**

Claude Code 2.1.223 added a `/teleport` hint to cloud sessions for this situation. The hint shows how to continue the session locally, which is done with the `--teleport` flag and the ID of the session:

```bash
claude --teleport <session id>
```

Replace `<session id>` with the ID of the cloud session that you want to pick up, and run the command on your local machine.